**Do existing MCP schemas break under the 2020-12 default?**

A simple Model Context Protocol (MCP) schema that relies only on `type`, `properties` and `required` behaves compatibly across JSON Schema versions. If it lacks a `$schema` declaration, it is treated as JSON Schema 2020-12. On these grounds SEP-1613, the proposal created on 2025-10-06 that set the default, calls itself technically a clarification instead of a breaking change. Some schemas written with draft-07 in mind, such as those using `dependencies` or positional array validation, can still require updates.